**Moving to Claude Code after learning agent concepts**

Someone who understands when to give an agent a tool, when to delegate to a sub-agent (a worker the main agent starts on demand) and when to attach a hook (a callback triggered automatically by an event) does not need to relearn those ideas for Claude Code. The reason is that Claude Code shares these three primitives with the Claude Agent SDK. Time spent learning the Agent SDK, for example through its Python API in Anthropic's Agent SDK workshop, therefore yields mental models that apply directly in Claude Code.